**Changing or adding billing emails for a Claude Console organization**

An organization that wants a different primary billing email address, or extra billing contact emails, makes that request through Anthropic's Support Team. Editing roles in the Claude Console will not do it. If a colleague's Billing or Admin role is taken away, the payment processor's billing email is not updated automatically, so an address belonging to that colleague needs to be changed by contacting Support.